The `required` array inside a Claude API tool's `input_schema` lists the parameters that are mandatory, and it should hold only those that are truly required. All remaining parameters should be optional and have defaults. A `get_weather` tool with the properties `location` and `unit` marks just the first of them:

```json
"required": ["location"]
```